**How do I actually execute the tool Claude asked for, using the TypeScript MCP client?**

Pass the tool's name and input to `callTool` on the MCP client object. The TypeScript client in the "Build an MCP client" tutorial walks through Claude's response content, skips anything that isn't a `tool_use` block (Claude's request to call a tool), and runs each one that is:

```typescript
const toolArgs = toolUse.input as { [x: string]: unknown } | undefined;
result = await this.mcp.callTool({
  name: toolUse.name,
  arguments: toolArgs,
});
```

The block's `input` field from the Messages API becomes the `arguments` of the MCP call. `callTool` also validates what comes back against the schema that the tool declared. A result that doesn't match the output schema makes it throw a `ProtocolError`, so the tutorial wraps the call in `try`/`catch`.